On a machine where the environment or an on-disk profile held a Claude API credential, Go SDK v1 skipped two other environment variables entirely. It read them only if both places lacked a credential. Version 2 of the SDK, used with API version `2026-10-21`, drops the condition, and all clients built by `anthropic.NewClient` are now affected by them. The variables to review before upgrading are `ANTHROPIC_CUSTOM_HEADERS` and `ANTHROPIC_WEBHOOK_SIGNING_KEY`.